**I send `context-1m-2025-08-07` to Claude Sonnet 4.5, so I get a million tokens of context. Why do my big prompts error out?**

That beta has ended. The 1M token context window beta for Claude Sonnet 4.5 and Claude Sonnet 4 had a retirement date of April 30, 2026, announced on March 30, 2026. Past that date, the `context-1m-2025-08-07` beta header has no effect on either model. Any request that exceeds the standard 200k-token context window returns an error.

To keep working with 1M tokens of context on the Claude API, migrate to Claude Sonnet 4.6 or Claude Opus 4.6. Both support the full 1M token window at standard pricing and need no beta header.